The MCP Apps Working Group covers only the interactive UI surface of the Model Context Protocol (MCP) and that surface's integration points. General agent orchestration is out of its scope and is split between two other MCP groups. Agent loops and sub-agent coordination belong to the Agents IG, and task management belongs to the Tasks and Events WG.